**I built a leaderboard from the Claude Code Analytics API, assuming one row per developer per day, and now one colleague shows up twice for the same date. Is this a duplicate bug?**

That is expected behavior. A record in the Claude Code Analytics API represents one combination of dimension values (the fields that describe who used Claude Code and how), not one person. An actor, meaning a user or an API key, gets a separate record for each combination of `terminal_type`, `customer_type`, `subscription_type` and `is_remote` that day.

Say your colleague worked in both `vscode` and `tmux`: those values differ, so the activity lands in separate records. Don't discard either one. Group the records by actor and sum them to get daily totals. If one record shows `num_sessions` of 5 and the other shows 2, the day's total is 7.